XML tags are off limits in both required metadata values of an Agent Skill, Claude's packaged unit of instructions and resources. Length limits apply as well. The short identifier may run to 64 characters, while the longer summary may run to 1,024 characters and cannot be left empty. A 70-character identifier or a blank summary breaks the rules. The identifier is the `name` field and the summary is the `description` field, both set in the YAML frontmatter at the top of `SKILL.md`.